**After turning auto-compact off, can you still shrink the conversation?**

Mei, a graduate student writing simulation code with Claude Code, switched off automatic compaction so that she decides when a conversation gets condensed:

```json
{
  "autoCompactEnabled": false
}
```

Hours into a session her context is filling up, and she wonders whether she has to re-enable the setting or start over.

She needs neither. The manual `/compact` command keeps working in Claude Code while auto-compact is off, so Mei types `/compact` at a point she chooses, such as after finishing a module.

One side effect comes with her setting: turning auto-compact off also turns off idle compaction. Mei shouldn't expect Claude Code to compact through either of those routes, neither when context approaches the auto-compact window nor through idle compaction. Running `/compact` herself is the way she compacts while the setting stays `false`.